**`zoom_video_sdk_cmd_channel_interface.h` and `zoom_video_sdk_audio_send_rawdata_interface.h`**

`helpers/zoom_video_sdk_cmd_channel_interface.h` is the Zoom Video SDK for Linux header for the command channel, and `helpers/zoom_video_sdk_audio_send_rawdata_interface.h` is the header for sending raw audio data. Both appear among the essential headers in the Linux API reference of the Zoom plugin in Anthropic's knowledge-work-plugins repository. They sit in the `helpers/` folder, yet their names lack the `_helper_interface.h` suffix that the other listed helper headers carry.

```cpp
#include "helpers/zoom_video_sdk_cmd_channel_interface.h"
#include "helpers/zoom_video_sdk_audio_send_rawdata_interface.h"
```